`ANTHROPIC_API_KEY=""` still counts as a credential for `ant`, the Anthropic CLI for the Claude API. The empty variable keeps its slot in the order in which `ant` resolves credentials, wins that slot, and the request authenticates with an empty key. Blanking it therefore does not make the CLI fall back to a saved login profile. The variable has to be unset, for instance for one command:

```sh
env -u ANTHROPIC_API_KEY -u ANTHROPIC_AUTH_TOKEN ant models list
```